`content` is a read-only String attribute of the `anthropic_beta_bedrock_memory` data source in the Anthropic Terraform provider. It holds the UTF-8 text of the memory, the document stored at a path inside a memory store. Its maximum size is 100 kB, which is 102,400 bytes. If the response uses `view=basic`, the attribute is `null` instead of containing the text.

```hcl
data.anthropic_beta_bedrock_memory.example.content
```